The Sybill plugin for Claude, which lets users ask AI about their sales calls, deals and pipeline, provides five tools. Its Claude marketplace listing gives them in this order:

```
ask_sybill
list_conversations
get_conversation
list_deals
get_deal
```

Two of the tool names refer to conversations and two refer to deals. The remaining one, `ask_sybill`, carries the plugin's own name.